**A null setting on a Claude Tag channel**

When a Slack channel fetched from the Claude API shows null for one of its Claude Tag settings, and the request did not ask for inherited values, the null means that the channel stores nothing for that setting and inherits it. This is the default view of the beta Get Slack Channel endpoint, `GET /v1/organizations/claude_tag/slack_channels/{id}`: omitting `include_inherited`, or setting it to `false`, limits `settings` to the channel's own stored values.